Sending Claude more than 5 images at once went beyond what the claude.ai interface allowed in a single turn, under the limits recorded in Anthropic's Claude Cookbook guide on retrieval augmented generation (July 2, 2024, reflecting the documentation then in effect). A set of 12 images, for example, exceeded that per-turn cap of 5 but fit within the larger allowance of 20 images per request. That larger allowance belonged to the Messages API.